**Is `system.message` allowed in `initial_events`? I've heard both yes and no.**

Both answers are correct, because Claude Managed Agents has two places with a field of that name. A scheduled deployment's `initial_events` accepts `system.message`. The `initial_events` of a session create call does not; it takes only `user.message` and `user.define_outcome`. Since validation at session creation is all-or-nothing, a stray `system.message` rejects the request and you get no session. To change the system prompt for one session, use the `agent` parameter instead: the form `{type: "agent_with_overrides", id, version?, ...}` can override `system` for that session only.